**Q: Does signing a BAA to get HIPAA readiness have any side effects on Enterprise Frontier Safeguards?**

It does, depending on the platform. HIPAA readiness requires a Business Associate Agreement (BAA) with Anthropic, and holding that BAA rules out Enterprise Frontier Safeguards (EFS, a beta feature) on two platforms other than Claude Platform on AWS. If your company plans to use EFS elsewhere too, weigh that before signing.

On Claude Platform on AWS itself, a BAA alone doesn't block EFS. What does block it is HIPAA readiness being turned on for the organization in question. The BAA also doesn't extend to EFS, so protected health information stays out of EFS workspaces.